Someone with a Zoom-specific question, feedback or an improvement request for the Zoom Developer Platform Agent Skills is invited to join the Zoom Developer Forum (devforum.zoom.us). A person unsure about how to contribute should instead look through existing GitHub issues first and then open a new one. This routing is set out under "Questions?" in CONTRIBUTING.md of the partner-built Zoom plugin in the anthropics/knowledge-work-plugins repository.